Grant writer Leila needs her finished proposals to end up in her team's network folder, which Windows keeps available offline through Offline Files. She uses Claude Desktop on third-party (3P) on Windows and would like the agent to rename and save the drafts as part of a task.

The safe routine has two steps. First, she works in a folder on the computer's `C:` drive and attaches that as the workspace folder, the folder where the agent reads, creates and modifies files. Second, she copies the results to the network folder herself. The reason is that in an Offline Files folder, a shell command meant to rename or save a file can instead delete it from both her computer and the file server, whether or not she ever approved deleting files.